Auditing the hosts that a Claude Tag Bundle allows takes two reads: its domain entries (allow and block rules) and its credentials. The second is needed because hosts allowed by credentials never appear among the listed entries. Entries added in claude.ai do appear. The listing can also contain entries that the API can neither update nor delete, which are called read-only entries. The beta Claude Tag API behind the listing is limited to Claude Enterprise organizations.